A finance manager building budget workbooks wants her analysts to approve each change Claude makes, and she asks the Office administrator how to remove the hands-off options. Two action slugs in the Claude Office add-in's `access_policies` allow/deny statements handle this.

Denying `permission_mode.accept_all_edits` removes the "Accept all edits" and "Skip all permissions" modes, and users in either one go back to "Ask before edits". Connector (MCP) "Always allow" choices are unaffected.

Denying `permission_mode.dangerously_always_allow` removes the "Dangerously always allow" button and the "Skip all permissions" mode that it switches to. Users in that mode move to "Accept all edits", or to "Ask before edits" if `permission_mode.accept_all_edits` is denied too. Since the manager wants analysts on "Ask before edits" and the button gone, the administrator denies both in one statement:

```json
{ "effect": "deny", "action": ["permission_mode.accept_all_edits", "permission_mode.dangerously_always_allow"] }
```